Propagation delay applies to every change made through the Claude IP allowlist Admin API (beta), removals included. A change can take up to 15 minutes to reach an organization's traffic, so a deleted range may not be blocked right away. In Claude Enterprise, some connections take longer than that. Following a write, the organization's applications should be watched for 403 responses, and any address that was missed should be added to the list.